Outside Kubernetes, on a VM or bare-metal host, an Idira Secure Workload Access (SWA) workload gets its Claude API identity token (a JWT-SVID) from a system service that runs `spiffe-helper -config helper.conf` under the workload's own user. Pointing `cert_dir` at tmpfs means the token stays off disk, but tmpfs is emptied at reboot, so the service has to create the directory on startup. If the service is managed by systemd, do this with `RuntimeDirectory=swa-agent/anthropic` and `RuntimeDirectoryMode=0700`.